**Q: I handle our team's shared resources but I'm not an Owner. Can I approve the skills people submit to our Claude organization, and where would I do that?**

Possibly. In a Claude Team or Enterprise organization, two kinds of people can review skill and plugin submissions to the organization library: Owners, and anyone whose role has Libraries set to "Can manage." If your role has that setting, you can review without being an Owner.

Reviews happen in Organization settings > Plugins & skills, on the "Requests" tab. Users submit an item with the "Publish to org" button. When the organization's Publishing setting is "Requires review," each submission needs approval before it's published.